`superclock-cannot-do` is the skill in the Superclock plugin for Claude that describes what Superclock cannot do. Its listing gives the reason: "so an assistant says so instead of pretending." The skill is meant for cases such as a person asking Superclock to pick the apps that a time limit counts, or to read their texts, calendar, Health data or contacts.